**I'm new to building MCP Apps for Claude. My app does its own OAuth sign-in, and someone told me I need to set "ui.domain". What does that do for me?**

The field is `_meta.ui.domain`, and you set it on your MCP App's resource. With it in place, conversations in Claude share a single sandbox origin for your app, and you need that shared origin when the app runs an OAuth flow of its own.

Claude checks the value against your connector URL, so the field depends on having one. A local stdio connector has no URL, which makes `ui.domain` unavailable there. To use it, deploy the server as a remote connector.